For a quick trial, the developer of a warehouse label-checking tool exposed the team's token-signing keys on a bare IP address and port 8443, then tried to register that location so the tool could call the Claude API. Anthropic does not accept such an address.

Workload Identity Federation restricts the issuer and JWKS (public key set) URLs that Anthropic fetches. They must use `https`, run on port 443, and have a public DNS hostname that resolves to public IP addresses. IP literals are refused.

The constraints cover only fetched URLs, which leaves two fixes. The developer can serve the keys from a compliant hostname and select the `explicit_url` JWKS source, or select `inline` and upload the key set. In both modes Anthropic compares `issuer_url` as a string, so that value may reference an internal hostname.